Priya, a release engineer, wrote her own deployment skill months ago and called it `ship`. After updating Claude Code, she sees a message at the prompt saying her skill didn't load, and typing the name no longer runs her steps.

The cause is a name clash. Claude Code includes a built-in `/ship` command, which opens a pull request or merge request and has Claude keep working on it, and a built-in `/steward` command, which starts that follow-up work on a pull request that's already open. These built-ins reserve names such as `ship`, `ship-local`, and `steward`. A custom skill or command with one of those names can fail to load, and Claude Code prints a message about it.

Priya can rename her skill and restart Claude Code, or keep the name and turn off the built-in command in her settings.